**`ANTHROPIC_API_KEY` in the Anthropic SDK for Go**

`ANTHROPIC_API_KEY` is the environment variable that supplies the default API key for the Anthropic SDK for Go. The SDK reads it with `os.LookupEnv("ANTHROPIC_API_KEY")`. With the variable set, a program can create its Claude API client without any key option. `option.WithAPIKey` is needed only to pass a key explicitly in code.

```go
// Key taken from ANTHROPIC_API_KEY
client := anthropic.NewClient()
```